**Q: Mappings are aligned and the full sync is done. Before I tell everyone that Google sign-in to Claude works again, how do I test it?**

Start with a sample of provisioned people and confirm that each email in the provisioning log matches the format that single sign-on (SSO) sends. Then ask an affected person to clear browser cookies for claude.ai and log in via SSO. They should land directly in your organization's workspace without any error. If emails are updated in SCIM but the person still can't log in, check for rogue free organizations or ghost accounts (wrong-email seats), then clear cookies and retry. These checks apply to Enterprise plans and Console organizations using SCIM provisioning with Google Workspace.